At a small brewery-supply wholesaler, nobody has set up federated identity for the Kubernetes cluster, and the developer won't get to it this month. He still wants Claude to reach the stock-levels MCP server, and he is comfortable generating certificates on his laptop.

The Anthropic Helm chart for MCP tunnels on Claude Platform (research preview) supports manual provisioning for this situation. Programmatic access through Workload Identity Federation is the recommended route, but the manual one skips it.

A manual install always begins with a tunnel created in the Claude Console, and the developer needs that tunnel's token and tunnel domain. He then does the following:

- He gets the tunnel token from the Console.
- He generates a CA and a server certificate himself, using `openssl` 1.1.1 or later.
- He registers the CA in the Console.
- He supplies the credentials to the cluster as Kubernetes Secrets.